**Self-test: vault behavior in five scenarios**

Each item concerns Claude Managed Agents vaults (beta, header `managed-agents-2026-04-01`), which hold an end user's third-party credentials and attach to a session through `vault_ids`.

**1.** A session is created with two vaults, and both contain a credential for the same MCP server. Which one authenticates?
*Answer:* The credential from the first vault with a match.

**2.** A multiagent session runs several threads. An agent on one of them declares that MCP server in its own definition. Can it use the credential?
*Answer:* Yes. Vault credentials cover every thread, and declaring the matching server in its definition lets the agent authenticate with them.

**3.** An environment variable credential has `header` and `body` both enabled in `injection_location`, the setting that controls where the secret is substituted. It is updated with `{"body": false}` during a session. What results?
*Answer:* Fields merge individually, so `header` stays enabled and body substitution stops. The session's credentials are re-resolved with no restart, as with a secret rotation, and later outbound requests follow the new setting.

**4.** The `mcp_oauth_validate` call, which checks an OAuth credential, returns the top-level `status` `unknown`. Should the user re-authorize?
*Answer:* No. `unknown` signals a 5xx, 429 or network failure, so wait and retry. Re-authorization is for `invalid`, where the grant is gone or the refresh was rejected with a 4xx. `valid` needs no action.

**5.** New OAuth tokens have arrived for an existing `mcp_oauth` credential. Write the Python rotation.
*Answer:*

```python
client.beta.vaults.credentials.update(
    credential.id,
    vault_id=vault.id,
    auth={
        "type": "mcp_oauth",
        "access_token": "xoxp-new-...",
        "expires_at": "2099-12-31T23:59:59Z",
        "refresh": {"refresh_token": "xoxe-1-new-..."},
    },
)
```